The end-to-end test for enforced file checks (beta) in Inference hooks for Claude Enterprise takes one upload. Wait about a minute after you begin enforcing, then, in a claude.ai chat, upload a file that your rules deny. Confirm that it's refused and that your AI security server's records show the deny. Avoid plain text and code files, which might get no file check. If the file goes through, review **Recent errors**, your rules, **Enforce verdicts**, **Mode**, **Requests inspected (%)**, and **Who is inspected**.